With a train to catch, Henrik asked his group of Claude Code helpers to shut down. Two stopped promptly. The third, which was in the middle of running a long test suite for his accounting plugin, is still active, and he wonders whether it ignored him.

Slow shutdown is a known limitation of Claude Code agent teams, an experimental feature that stays disabled until `CLAUDE_CODE_EXPERIMENTAL_AGENT_TEAMS=1` is set in `settings.json` or the environment. In an agent team, a lead session coordinates teammates, each a separate Claude Code instance with its own context window. A teammate finishes its current request or tool call before shutting down, and that can take time.

A teammate that is partway through a lengthy tool call, such as Henrik's test run, therefore completes that call first. He should allow some time for this whenever he winds down a team.